**Our LLM gateway expects tokens whose audience is the gateway itself. With company sign-in on, can Claude Code send that kind?**

It can. The `bearerTokenType` field inside `inferenceIdpOidc`, the managed setting for signing in to an LLM gateway with company accounts, decides which token Claude Code hands to the gateway. There are two values. `"id_token"` is the default, and its audience is your client ID. `"access_token"` has your gateway as its audience, which is the one you want here. When you choose `"access_token"`, the `scopes` field becomes required, so list the scopes to request as well. The `inferenceIdpOidc` setting requires Claude Code v2.1.347 or later.